**Code review: `values.yaml` for a manually provisioned MCP tunnel**

A teammate submitted these values for version 2.1.0 of the Anthropic Helm chart that deploys MCP tunnels, a Claude Platform feature in research preview:

```yaml
setup:
  enabled: false

external:
  tunnelTokenSecretName: team-token
  serverCertSecretName: team-cert

gateway:
  config:
    routes:
      docs: http://docs-mcp.internal:8080
```

**Mode.** Disabling setup means manual provisioning without Workload Identity Federation. The chart will make no API calls, run no setup component and include no cert-renew CronJob. The tunnel, its token and its domain must come from the Claude Console.

**Blocking: missing domain.** The key `gateway.config.tunnel_domain` is absent, and it is required whenever `setup.enabled` is false. Only with setup enabled does the chart supply the domain itself, as a `-tunnel-domain` flag fed from the Secret. Add `tunnel_domain` beside `routes`.

**Secret names.** The names `team-token` and `team-cert` are acceptable, because the chart lets you choose them. The keys inside are fixed: the first Secret needs `tunnel-token`, and the second needs `tls.crt` and `tls.key`.

**Routes.** Each entry under `gateway.config.routes` pairs a route name with the URL of an upstream MCP server, and the `docs` entry has that shape. Check the cluster's Service CIDR, though. Some managed Kubernetes distributions place it outside the standard private ranges, and routes to in-cluster Services there need `gateway.config.upstream.allowed_ips`.

Please render the corrected chart and attach the output for review before installing:

```bash
helm template mcp-tunnel \
  oci://us-docker.pkg.dev/anthropic-public-registry/charts/mcp-tunnel \
  --version 2.1.0 \
  -n mcp-tunnel \
  -f values.yaml > rendered.yaml
```